Visitors to a science museum ask its guide app things like "where can I leave my stroller?" The app has many tools with descriptive text but no naming scheme, and the developer would like Claude to look for the right one in ordinary words.

That is how the BM25 variant of the tool search tool works in the Claude API. With `tool_search_tool_bm25_20251119`, available on Claude 4.5 and later models, Claude searches the tool catalog with natural language queries. Each query can be up to 500 characters long. The variant is added to the `tools` array like this:

```json
{
  "type": "tool_search_tool_bm25_20251119",
  "name": "tool_search_tool_bm25"
}
```

The museum's own tools go in the same array, with `defer_loading: true` on those that should load only when found. The alternative regex variant uses Python patterns instead, capped at 200 characters.